A federation profile with `workspace_id` set is how the Anthropic CLI (`ant`) supplies a workspace ID to a Workload Identity Federation rule that needs one. Workload Identity Federation is the Claude API authentication method for non-interactive workloads such as CI, servers and containers. Put `workspace_id` in the federation profile, then set `ANTHROPIC_PROFILE` to that profile's name. Exporting `ANTHROPIC_WORKSPACE_ID` is not enough, because `ant` doesn't pass it into the exchange when no profile is used.